`/analyze`, `/explore-data` and `/write-query` are three slash commands in Anthropic's Data Analyst plugin (anthropics/knowledge-work-plugins). `/analyze` answers data questions, ranging from quick lookups to full analyses. `/explore-data` profiles and explores a dataset to understand its shape, quality and patterns. `/write-query` writes optimized SQL for the user's dialect with best practices.